`marketplace_updated` can mean either of two things on the Compliance API Activity Feed of a Claude Enterprise organization. The marketplace's default installation setting may have changed, or an administrator or owner may have started a synchronization in claude.ai. In the first case that one event is the whole record: no per-plugin events follow, although the organization-wide value changes for every plugin that inherits the default.